Over fifteen years in medical device sales, Renée has collected hundreds of LinkedIn connections. Now that she is job hunting, she cannot tell which of them work at the companies she is targeting, or what to do about the ones who do.

The contacts skill in Recruiter BFF, a free job search plugin in the Claude marketplace, addresses that problem. The listing says the skill helps the user find and use the people who can help their search. It works from the user's LinkedIn connections export, matching it to the companies the user is pursuing, and it picks one next move per person. For Renée, the input is her exported connections, and the result is a single next step for each relevant contact.